**`isLocalDevMcpEnabled` and plugins in `org-plugins/`**

Setting `isLocalDevMcpEnabled` to `false` doesn't stop the local MCP servers of a plugin in `org-plugins/`, the system-wide organization plugins directory of Claude Desktop on 3P. Claude Desktop starts those servers anyway. The exception is servers bundled in `.mcpb` and `.dxt` files, known as desktop extensions, which are excluded from this behavior.